A smart-building controller asks claude-opus-5-6 to plan the evening shutdown. The reply contains a tool call to lock the doors, and then the model refuses to go further. Should the controller lock them?

It should not. With Resumable Messages, the Claude API beta enabled by the header `resumption-2026-10-08`, an application must never run tool calls from a refused response. The next step is to check `stop_details.resumption`, which says whether another model can take over the turn. Its `type` has two values:

| `type` | Meaning |
| --- | --- |
| `available_on_other_model` | Another model can take over. Send the request again with the token within 5 minutes. |
| `unavailable` | No handoff is offered. The right response depends on the refusal's category and on whether the request was resuming a paused turn. |